Every token Claude sends to Marta's OAuth server fails validation, although she has configured the keys and issuer correctly. Her library's log complains about an unexpected token type. She maintains the backend for a hotel booking platform.

This can happen with a Claude Tag authorization server connection. The server must accept both `oauth-wag+jwt` and `JWT` as the identity token's `typ` header, and some libraries reject `oauth-wag+jwt` unless configured to allow it. Marta should enable both values.

The rest of verification belongs to a standard JWT or OIDC library configured with four things:

- Issuer: `https://identity.anthropic.com/agents`, matched exactly.
- JWKS URL: `https://identity.anthropic.com/agents/jwks.json`, accepting ES256 only.
- Audience: the exact value in the console's **Audience** row.
- Expiry: tokens expire 10 minutes after issue, so check `exp` with up to 60 seconds of clock skew.